**Do two Slack threads share a working environment?**

No. Ask Claude for work in one thread and then in another, and the requests are handled in two distinct environments, even when both concern the same GitHub repository. In Claude Tag, separate threads are separate sessions, and every session gets its own isolated sandbox equipped with the same standard collection of preinstalled tools.